**Message threads and replacing an async tool result**

On a message thread in the Claude API, a later request can't change an earlier message. This affects async tool calls, whose handling sometimes calls for replacing a `tool_result` block that was already sent, for example after an application leaves out an empty response from Claude. To make the replacement, the application edits its own copy of the conversation and replays the conversation in a new thread.